**What people commonly build Claude skills for**

Producing consistent, high-quality output is one frequent reason to write a skill for Claude. Running a multi-step process with a consistent methodology is another, and a third is adding workflow guidance on top of the tool access an MCP server provides. Anthropic says it has observed these three patterns and names them document & asset creation, workflow automation, and MCP enhancement in "The Complete Guide to Building Skills for Claude."